**MIND from Mind Security Inc**

MIND, the product of Mind Security Inc, integrates with the Claude Compliance API, which lets security platforms monitor Claude activity. It does three things with that access: it discovers Claude usage across the organization, correlates the usage with user identities, and classifies the data shared in chats and files. Security teams can then detect data risk in Claude alongside SaaS, endpoint, and GenAI activity. The Compliance API provides conversation content such as chats and uploaded files for Claude Enterprise, not for Claude Platform.